"Key terms to note" is the green-coded part of the SaaS example for the contract-review skill in Anthropic's Small Business plugin. It covers four items in the sample contract. Payment is monthly and auto-charged, and service suspends immediately if the credit card is not kept current. Data can be exported at any time and for 30 days after termination, so the export should be planned before cancellation. California law governs, with disputes going to Santa Clara County courts. The uptime SLA (service level agreement) is 99.5% monthly, with credits issued as account credits, not cash.